# Questions and answers: scoping skills in Claude Code

**What does a skill for one package look like on disk?**
It is a folder under that package's `.claude/skills/` directory that contains a `SKILL.md` file. Create the folder with a command such as `mkdir -p packages/api/.claude/skills/api-testing`. The file opens with frontmatter, and Markdown instructions follow it:

```markdown
---
name: api-testing
description: Testing patterns for the API package. Use when writing or modifying tests in packages/api/.
---

## Test structure

Tests are in `src/__tests__/` mirroring the `src/` directory structure.
Each route file has a corresponding `.test.ts` file.
```

**Can the backend and the frontend have different skills?**
Yes. Each subdirectory holds its own. A file in `packages/api/` lets Claude Code load api-testing from `packages/api/.claude/skills/`, while a file in `packages/web/` lets it load component-patterns from `packages/web/.claude/skills/`.

**My skill concerns migration files, not one package. Where should it go?**
Keep it in the repository root's `.claude/skills/` and scope it by file pattern. Put a glob such as `**/migrations/**` in the skill's `paths` frontmatter field, and Claude loads the skill automatically when it works with matching files.

**I started in `packages/api/` and added a sibling directory. Are the sibling's skills available?**
They are if you added the directory with the `--add-dir` flag or the `/add-dir` command. If you listed it in the `additionalDirectories` setting, its skills load only when that setting is in `.claude/settings.local.json` and Claude Code is v2.1.349 or later.